**Briefing: Where Risk Figures in a Pre-Meeting Prep Come From**

*Subject:* portfolio analytics and risk in the `/pre-meeting` skill of Claude for Financial Advisors, Anthropic's plugin for Claude Cowork.

*Who runs it.* The skill sends the earlier data pulls out together as read-only `source-extract` subagents, but analytics (for example through BlackRock Advisor Center) is an exception. Claude performs it directly after the parallel pull returns, for three reasons: it depends on the holdings that pull brought back, it can put questions to the advisor, and it can save a portfolio. A read-only subagent does none of those things, and handing it the task yields `PARTIAL` with the analytics silently missing.

*What Claude may not produce.* If no analytics platform is connected, the prep contains no volatility, stress, scenario or risk-driver figure of Claude's own making, whether derived from assumed sensitivities, asset-class rules of thumb or the holdings themselves. Quoting a figure that another connected system returned is permitted, with attribution to that system and its reference. When analytics do run, they sit on top of the performance and drift figures from the portfolio data system and never replace them.

*How figures are traced.* When the advisor chooses an existing saved portfolio, Claude reads it by id before any analysis, so the document can say what it holds and as of when. Today's positions are not re-keyed into it, as that would overwrite the artifact. Citations point to that portfolio and its date, and the Portfolio Review section names it. The "figures computed on" note identifies each account and position the saved portfolio omits, including positions excluded when it was built, so that it reconciles to the household total. The same caveat accompanies the stress test.